**Doesn't Compose hand everything in `.env` to the container? I'm trying to give a new credential to my self-hosted Claude Managed Agents server.**

Not in this stack. The server container gets only the variables named in the `environment:` list of the `cma-server` service in `docker-compose.yml`. Passing another one takes three steps:

1. Add the variable's name to that `environment:` list.
2. Set its value in `.env`.
3. Run `docker compose up -d`.

Don't substitute a restart for the last step, because a restart doesn't reread `.env`.

Keep a note of what you added. An upgrade replaces `docker-compose.yml`, so you have to make the same edits in the new release's file before you start its stack.